At the end of term, a school administrator asks @Claude, connected to BigQuery through the bigquery plugin from anthropics/claude-tag-plugins, to clear out last year's attendance table. Her project holds several tables with similar names. The endpoint reference in the plugin's bigquery-api skill warns about requests like this one.

A `DELETE` on a BigQuery dataset, table, routine or model is irreversible, and so is `WRITE_TRUNCATE`, one of the `writeDisposition` values a job can use on its destination table. The skill tells Claude to confirm the fully-qualified target before issuing any of them, and to prefer a `dryRun` or a `SELECT` first. For her request, that means settling exactly which project, dataset and table are meant, and preferably running a `SELECT` on it, before sending `DELETE /projects/{p}/datasets/{d}/tables/{t}`.